During a code review at a game studio, someone notices that the credential for the team's build-status bot was pasted into a public repository. The bot's tools are reached through an MCP tunnel in Claude Enterprise, and the pasted value is the tunnel's connect token, the secret that the tunnel client reads at startup. The developer's first instinct is to run the usual rotation steps.

Those steps are the wrong ones here. Routine connect token replacement deliberately leaves the old token active until every install of the tunnel stack has moved to a new one. A leaked token has its own procedure: respond to the leaked credential, and follow that instead of the routine replacement. This applies to research preview tunnels as well. For those tunnels an ordinary replacement begins with the upgrade guidance, but a leak still goes to the leaked credential procedure.